**I'm comfortable editing config files. Can I get a Claude Code teammate's agent definition restored without opening a session just to click through the trust dialog?**

Yes. When Claude Code reports `Its agent definition was not restored` because the definition file's folder isn't trusted, you can record the trust directly. Open `~/.claude.json` and set the `hasTrustDialogAccepted` entry to `true` under the project key for that folder.

Copy the key from the debug log, which prints the exact `projects["<path>"]` key to use. Don't substitute a parent path, since trust for a parent folder doesn't satisfy the check on an agent team teammate's subagent definition. This edit is the alternative to running `claude` in the named folder and accepting the dialog.